**A steering instruction for fewer thinking blocks**

A steering instruction is prompt text that influences when adaptive thinking, the default mode on Claude Sonnet 5, triggers. It is useful if thinking blocks appear more often than desired, which can happen with large or complex system prompts. For example:

```text
Thinking adds latency and should only be used when it will meaningfully improve answer quality, typically for problems that require multistep reasoning. When in doubt, respond directly.
```

Measure how the change affects performance.